The shell startup file on a developer's laptop exports `ANTHROPIC_API_KEY` for a personal trivia-night project. At work she builds a bike-share support bot, and before each work command she unsets the variable by hand, then restores it afterward.

Claude Platform's `ant` CLI has a global `--profile` flag that removes this routine. It names the profile to use for that one command:

```bash
ant beta:agents list --profile bikeshare
```

On the latest version of `ant`, the profile given with `--profile` wins over both the `ANTHROPIC_API_KEY` and `ANTHROPIC_AUTH_TOKEN` environment variables. Her exported personal key can stay where it is, and the command still runs with the `bikeshare` profile. That precedence is tied to the latest version, so she should update `ant` before dropping the manual unsetting.